**Effective spend limit**

The effective spend limit is the cap on a member's usage credit spending in a Claude Enterprise organization, resolved from a hierarchy of scope levels. A member who has no per-user override inherits the limit set for their seat tier, their group (if the organization uses group-based limits) or the organization-wide default. `GET /v1/organizations/spend_limits/effective` returns every current member with the resolved limit, the `source` it was resolved from and their period-to-date spend. The endpoint is part of the Claude Enterprise Admin API, in public beta for Enterprise plans with usage credits enabled.